A game studio's tools programmer, Yusuf, has Claude delegate a refactor to a helper agent that works in its own separate copy of the project. The helper finishes, and his Python script needs to tell reviewers where the changes are.

The answer is in the `"completed"` output of Claude Code's `Agent` tool, read from `UserMessage.tool_use_result` in the Python Agent SDK. `worktreePath` is present when Claude Code kept the subagent's isolated worktree, and it says where to find it. `worktreeBranch` is present when Claude Code created that worktree with git, and it names the branch.

Each key is omitted when it doesn't apply, so he checks them separately:

```python
def report(result: dict):
    if result["status"] == "completed":
        path = result.get("worktreePath")
        branch = result.get("worktreeBranch")
        if path:
            print("Worktree:", path)
        if branch:
            print("Branch:", branch)
```